**Letting the model say whether it wants to keep working**

A developer may prefer that Claude pick which tool calls return later and which return an ordinary result. The Claude Messages API has no setting in a tool's definition for this, but the developer can give the tool an extra input that expresses the preference. The input alone changes nothing: the call turns async only when the application sees the choice and sends a running result (`status: "running"`) first. In async tools, `run_in_background` is an example name for such an input.